**What an MCP retry carries after `InputRequiredResult`**

A new id, the original params, and `inputResponses` make up the follow-up request that a Model Context Protocol (MCP) client sends after a server asks for input. In the 2026-07-28 specification's example, the first request (id: 1) is answered by an `InputRequiredResult` holding `inputRequests`. The second (id: 2) supplies the answers and receives the server's response. These two trips form the Multi Round-Trip Requests pattern.